# What the procedure-coding Skill Does

The procedure-coding skill lives in Anthropic's `anthropics/healthcare` GitHub repository, under `plugins/healthcare/skills/procedure-coding`. It takes the clinical documentation of a single encounter and assigns the procedure codes that a professional coder would put on the claim. Requests such as "code this encounter for procedures", "what CPT codes apply", "assign HCPCS codes" and "code this op note" are the kind it is meant for, along with any task that turns visit notes or operative reports into claim-ready codes.

## Two code sets

The skill works with two systems. As it describes them, CPT codes are five digits long and represent physician services, procedures and quality measures; the Category II tracking codes within CPT take the form of four digits followed by F. HCPCS Level II codes consist of one letter and four digits, and they pick up the supplies, devices and non-physician services that CPT leaves uncovered.

## Step 1: building the list of services

Before any code is chosen, the skill has Claude read the note and list each distinct billable service performed at the encounter. The list is built category by category:

1. Evaluation and management
2. Ancillary services that ride alongside the visit
3. Procedures and surgery
4. Laboratory and pathology
5. Imaging
6. Medicine services

Three kinds of item stay off this list even when the note mentions them. A service that was planned but not performed is excluded. So is a result carried forward from a prior date. Anything already bundled into a procedure's global package is also left out.